**`max_uses` in the web search tool schema**

`max_uses` is a field in the schema of Claude's built-in web search tool. It limits how many searches Claude can perform, which prevents excessive API calls. This Python schema for the Claude API allows five:

```python
web_search_schema = {
    "type": "web_search_20250305",
    "name": "web_search",
    "max_uses": 5
}
```

The number counts searches, and one search returns multiple results. The limit matters because Claude may decide, after reading the initial results, that additional searches are needed.